An energy utility's developer adds a meter-data MCP server to the company's tunnel. The server is healthy, but calls from Claude never reach it, and the proxy log contains this line:

```
IP validation failed
```

The message comes from the proxy in an MCP tunnel for Claude Enterprise. That proxy connects only to addresses inside an allowed range and logs `IP validation failed` for any address outside one. Out of the box, the allowed set is just the RFC 1918 private ranges. The meter-data server sits on an IPv4 address outside those ranges, so the developer needs to allow that additional address range.

A second network rule applies as well. The proxy reaches MCP servers over IPv4 only, so a server behind the tunnel has to be reachable on an IPv4 address.